**Quick check on something that puzzled me. Our Anthropic telemetry destination is in metadata-only mode but still reports a content byte limit. Is it just stored there, waiting, without doing anything yet?**

Yes, that is how it works. On the Anthropic Terraform provider's `anthropic_beta_telemetry_destination` data source, `traces.content_mode` says what exported spans contain, and it is either `metadata_only` or `content`. A destination set to `metadata_only` keeps its `traces.max_content_bytes` value, which is the most bytes of content one span can hold. The value starts to apply once `content_mode` is `content`. At that point the API shortens longer content (model prompts and responses, tool inputs and outputs) to that size before delivering each span.